On 2026-11-09, Anthropic's Python SDK picked up a pair of new models in a single release. Someone tracing when these model identifiers first entered the Python package will find them in version 2.7.0, published the day before 2.8.0. The exact strings it added were `claude-fable-5-2` and `claude-mythos-5-2`.